**Anthropic Interviewer: what it is and what it records**

Anthropic Interviewer is a research survey tool. It runs on Anthropic's consumer products, such as Claude Free, Pro, and Max. It is not currently available on commercial products such as Claude for Work and the Anthropic API, so the people who take part in its studies do so through a consumer product.

How Anthropic handles an interview depends on the date the session was completed. The Anthropic Privacy Center has one article for sessions completed on or after September 29, 2026, and a separate article for sessions completed at other times. What follows applies only to the first group.

For a session completed on or after September 29, 2026, Anthropic collects four kinds of information:

1. The responses the participant gives during the interview.
2. Any survey or study metadata associated with it.
3. Associated account data.
4. Metadata about the participation itself, for example timestamps and session identifiers.

Anthropic's collective name for these four categories is "Study Participation Data". The term therefore covers more than the words a person contributed: account data and session identifiers fall under it too. Anthropic's Privacy Policy gives further detail on how this data is handled.

Collection is tied to use. For these sessions, a participant's responses may be used for research and improvements, and so may the participant's account information. Someone on Claude Pro who completes an interview in October 2026, for instance, should expect that both the answers and the related account information may serve those purposes.